As the Owner of her design agency's Claude Team plan workspace, Ingrid recently turned on internet lookups for everyone. A colleague now has a question about how those lookups behave that she cannot answer, and she is unsure where to take it. The feature is web search, which lets Claude search the internet and cite its sources. On Team and Enterprise plans, an Owner or Primary Owner enables it in Organization settings > Capabilities. For web search questions or support, the place to go is the Online Safety Contacts page in the Claude Help Center, at https://support.claude.com/en/articles/11174660-online-safety-contacts. Ingrid opens that page for her colleague's question. Content removal requests follow a different route, through the page titled "Report, block, and remove content from Claude."